**Checking file writes with a prompt**

One way to screen file writes in Claude Code for sensitive content, path traversal, credentials and system paths is to give an LLM a prompt that answers 'approve' or 'deny' before the tool runs:

```json
{
  "type": "prompt",
  "prompt": "Validate file write safety. Check: system paths, credentials, path traversal, sensitive content. Return 'approve' or 'deny'."
}
```

The hook-development skill of the plugin-dev toolkit places this object under `"matcher": "Write|Edit"` and uses it as its sample PreToolUse hook.